Fundraisers at a university's alumni office end each call with one of their own labels, such as "pledged" or "call back in spring," plus a few lines of notes. Their donor database is a separate product, and someone retypes everything on Fridays. Kwame, the office's lone developer, wants those labels and notes to flow across on their own.

The Zoom plugin for Claude, a partner-built plugin in Anthropic's knowledge-work-plugins repository, lists a call disposition and notes pipeline among its Zoom Phone scenarios. A disposition is the recorded outcome of a call. The pattern uses two events, `zp-save-log-event` and `zp-notes-save-event`, to capture custom dispositions and sync them to third-party systems. For Kwame, the donor database is that third-party system, and the office's own labels are the custom dispositions his code would catch and pass along.